The README of `anthropics/financial-services` (Claude for Financial Services) warns that nothing in the repository constitutes investment, legal, tax or accounting advice. It says the agents draft analyst work product, such as models, memos, research notes and reconciliations, for review by a qualified professional, with every output staged for human sign-off. Per the README, the agents do not make investment recommendations, execute transactions, bind risk, post to a ledger or approve onboarding. Users are responsible for verifying outputs and for compliance with the laws and regulations that apply to their firm.